**When changing the binding setting may not help**

A Claude API request fails with a complaint about `budget_tokens`, `temperature`, or a prefilled reply, or it reports that something "cannot be modified". Setting `prefix_mismatch_behavior` (beta header `thinking-binding-controls-2026-08-01`) might leave each of these in place. The same goes for a message that halts after "Invalid `signature` in `thinking` block". They resemble the prefix check failure seen on preserved-thinking models such as `claude-opus-5-6`, yet they lack its identifying words: "The block is bound to a different conversation."